# Worked Example: Linting Each Edit, Then Checking the Build

A plugin author wants Claude Code's file edits linted automatically and wants a build confirmed before work stops. Two patterns from "Common Hook Patterns", the reference in the hook-development skill of the plugin-dev plugin (anthropics/claude-plugins-official), cover these goals.

The Code Quality Checks pattern handles the linting. It runs linters or formatters on file edits through a command hook, one that executes a shell command, on the PostToolUse event with the matcher "Write|Edit":

```json
{
  "PostToolUse": [
    {
      "matcher": "Write|Edit",
      "hooks": [
        {
          "type": "command",
          "command": "bash ${CLAUDE_PLUGIN_ROOT}/scripts/check-quality.sh"
        }
      ]
    }
  ]
}
```

The example check-quality.sh is short:

```bash
#!/bin/bash
input=$(cat)
file_path=$(echo "$input" | jq -r '.tool_input.file_path')

# Run linter if applicable
if [[ "$file_path" == *.js ]] || [[ "$file_path" == *.ts ]]; then
  npx eslint "$file_path" 2>&1 || true
fi
```

Suppose the edited file ends in .ts. The script captures its input with `input=$(cat)`, pulls the path out of `.tool_input.file_path` using jq, finds that the extension qualifies, and runs `npx eslint` on the file. A .js file follows the same route. For any other file, such as Cargo.toml, the condition is false and no linter runs.

Build Verification handles the second goal. It is a prompt-based hook on the Stop event with the matcher "*". Its prompt checks whether the Write/Edit tools were used and, if they were, whether the project was built (npm run build, cargo build, etc.). An unbuilt project leads the hook to block and request a build. The pattern exists to catch build errors before committing or stopping work.